Two teammates, one on a Linux laptop and one on Windows, want to test whether Claude can run their lint, type-check and test commands side by side. Neither wants to edit a configuration file for a quick trial.

Claude Code's Code Mode suits independent commands that can run at the same time, because Claude writes JavaScript that makes the tool calls together. The feature is experimental and off by default. It turns on when the environment variable `CLAUDE_CODE_EXPERIMENTAL_CODE_MODE` is `1`, and for a trial the shell is the place to set it.

On macOS, Linux or WSL:

```bash
CLAUDE_CODE_EXPERIMENTAL_CODE_MODE=1 claude
```

In Windows PowerShell:

```powershell
$env:CLAUDE_CODE_EXPERIMENTAL_CODE_MODE = "1"
claude
```

Both need Claude Code v2.1.323 or later in an interactive terminal session, and the Windows machine needs Git for Windows installed.